An instructional technology specialist is tracing how a lesson plan, a student handout and an observation form all get produced for one request. She expects a separate build step for each file and goes looking for them.

The `k12-lesson-plan-creation` skill in the GitHub repository anthropics/k12-teacher-skills uses a single step. On its Word path, where each document is delivered as an editable Word file, the skill tells Claude to render every Word document with one command, run in the same turn:

```bash
bash scripts/render_all.sh lesson.json "$OUTPUT_DIR"
```

The first argument is `lesson.json`, the file that holds the lesson's content and lists its documents. The second is `$OUTPUT_DIR`, the folder the files are written into. One run produces an editable `.docx` for each document in `lesson.json`, so there are no per-file build steps to find.